**Briefing: questions and answers on the Ceviche plugin for Claude**

*What is Ceviche, and who uses it?*
Ceviche describes itself as the finance operations platform for venture funds and fund administrators. Its scope is bills, approvals, and allocations across funds and entities.

*What is its place in the Claude marketplace?*
Ceviche is listed there as a plugin for asking questions about a fund's bills, approvals and allocations. The listing marks it "Read-only." The connection through which Claude reaches a team's Ceviche books is named Ceviche MCP.

*Which tools does Ceviche MCP give Claude?*
There are five of them: `aggregate`, `describe`, `fetch`, `search` and `whoami`.

*Can any of those tools alter the books or move money?*
None of them can. All five are read-only, and Ceviche's listing spells out the consequence: "Claude cannot create, change, approve or pay anything." Entering a new bill, editing an allocation, signing off on an approval and sending a payment are all outside what Claude can do through Ceviche MCP.

*Is Ceviche MCP available to a team automatically?*
It is turned on per team, so a team that wants it has to ask. The team is the unit for which it is enabled, and Ceviche is the party to contact.

*Where does that request go?*
A team writes to Ceviche at operations@ceviche.ai to have Ceviche MCP turned on.